"What exactly do I type?" asks a freelance web developer who uses Claude Code through Claude Platform on AWS. He has already updated to version 2.1.331 and checked the requirements for the experimental feature he wants, but he needs the line that starts a terminal session with it enabled.

The feature is Code Mode, in which Claude combines related tool calls into one piece of JavaScript. It is switched on by setting an environment variable in the same command that launches Claude Code:

```
CLAUDE_CODE_EXPERIMENTAL_CODE_MODE=1 claude
```

The variable is named `CLAUDE_CODE_EXPERIMENTAL_CODE_MODE`, its value is `1`, and `claude` starts the program. This step is needed because Code Mode stays off until the user turns it on. Anthropic's November 23, 2026 changelog entry gives this command for terminal sessions on Amazon Bedrock, Google Cloud's Agent Platform, Microsoft Foundry, and Claude Platform on AWS.